**"Delete and continue" and "Use another account" in Claude for Outlook**

"Delete and continue" and "Use another account" are the two choices available when a different Claude account opens Claude for Outlook and the previous account left conversations or writing style data. "Delete and continue" deletes the previous account's data, which cannot be recovered. "Use another account" signs out and deletes nothing. Because all users of the storage share the Writing style and Instructions fields, the deletion can change those fields for the signed-in user too.